To see where Claude Code wrote the entry that hides `.claude/settings.local.json` from git, work out which file serves as your global git excludes file. The fallback is `$XDG_CONFIG_HOME/git/ignore`, or `~/.config/git/ignore` on a machine with no `XDG_CONFIG_HOME` set. Those fallbacks are skipped, and `**/.claude/settings.local.json` goes to a file of your choosing, if your global git config gives an absolute or `~`-prefixed path for `core.excludesFile`.